Threshold compaction, fully named compaction at a token threshold, hands the timing decision to the Claude API. The developer adds one parameter to ordinary requests to set a trigger, and when input tokens reach that trigger the API compacts, meaning Claude summarizes the older turns on the server. The response is appended to the history as usual, and the API drops what came before the compaction block. The feature is in beta.